"Match last quarter's deck layout" is an instruction to include when asking Claude Cowork to build exec slides from a variance workbook. It points Cowork at an actual deck, such as `Q4-board-finance.pptx` in the working folder that Cowork reads from. The earlier deck then acts as the example itself, which replaces a written description of the template.